**Someone told me Atlassian customers run something like five million AI agents a month. That sounds inflated. Is it real, and are they all Claude?**

The number matches Anthropic's Atlassian case study, which reports that more than 5 million agents ran in customers' business workflows in a single month. It adds that the figure keeps climbing as customers place agents into more loops in their workflows. Those agents are not all Claude, though. Claude drives the most complex of those experiences, while Google's Gemini Flash family is Atlassian's default for general-purpose, high-volume customer agents.